**Order of steps for receiving Zoom RTMS data**

Joining comes last when the Zoom plugin's AI integration examples set up a stream of meeting data. First a webhook handler receives `{ event, payload }` and ignores anything other than an RTMS start event. Next it creates a client, sets any audio parameters and attaches the callbacks that will process data. Only then does it pass the webhook payload to `client.join(payload)`. The package behind these calls, in the anthropics/knowledge-work-plugins examples, is `@zoom/rtms`.

```javascript
import rtms from "@zoom/rtms";

const RTMS_EVENTS = ["meeting.rtms_started", "webinar.rtms_started", "session.rtms_started"];

rtms.onWebhookEvent(({ event, payload }) => {
  if (!RTMS_EVENTS.includes(event)) return;
  const client = new rtms.Client();
  client.setAudioParams({ codec: 1, sampleRate: 1, channel: 1 });
  client.onAudioData((buffer, timestamp, metadata) => { /* use buffer */ });
  client.join(payload);
});
```